A red error block in the Deal Desk starter UI, paired with a 501 in the dev-server log, tells a participant in Anthropic's Claude Managed Agents workshop which route handler is still unfinished. Clearing it means writing the SDK call below the comment that sketches it, so the handler returns before its final line; the request has already been parsed. Only the event stream route (TODO 5) works another way, with a loop to fill in around the `write(event)` callback from `lib/sse.ts` and a `throw` to remove. The line producing those errors elsewhere is `return stub("TODO n", "...")`.